The `scopes_supported` field, part of an MCP server's Protected Resource Metadata document, does not have to be a complete catalog. Under Model Context Protocol (MCP) authorization for HTTP-based transports, version 2026-07-28, a server is not required to surface every dynamically issued scope through that field. Servers do have a related SHOULD-level expectation, which is to strive for consistency in how they construct their scope sets.